Expiry of a credential is enough to make requests fail on a Claude Enterprise MCP tunnel. Three credentials have this effect: the connect token, which lets a tunnel client connect; the server certificate, which identifies your proxy to Anthropic; and the certificate authority (CA), which signs that certificate. A deployment that uses your own certificates, in place of ones that the setup component creates, needs no setup token and has different upkeep.